**Vendor review: who operates Claude on Vertex AI?**

*I'm filling in a vendor spreadsheet with an "operated by" column. For Claude on Vertex AI I wrote Anthropic, since it's their model. Correct?*

Change that cell to Google. Google operates Vertex AI, and Claude there is now documented under the name "Claude Models on Google Cloud (Google managed)", as part of Google Cloud's Agent Platform.

Anthropic belongs on a different row. Claude Models on Google Cloud (Anthropic managed) is a separate product: the Claude API, operated by Anthropic and reached through a Google Cloud project. The two names differ only in the parenthetical, and that parenthetical names the operator, so copy each name into the spreadsheet in full.